Find sessions, inspect one, read its conversation: an export of on-machine Claude Enterprise activity has those three needs, all metered by the shared Compliance API rate limit and exempt from the second request budget placed on remote session endpoints. Finding uses `GET /v1/compliance/apps/sessions/local`, inspecting adds the ID as `GET /v1/compliance/apps/sessions/local/{session_id}`, and reading uses `GET /v1/compliance/apps/sessions/local/{session_id}/messages`. Together they form the local session endpoints, and the key must carry the `read:compliance_user_data` scope for every one.